**Troubleshooting: Create Federation Issuer does not return 200**

*Applies to:* the beta Claude API endpoint `POST https://api.anthropic.com/v1/organizations/federation_issuers`, which registers an OIDC issuer that Anthropic will trust for workload identity federation.

*Where to look first.* Read the response body as well as the status line. When this endpoint fails with a code of its own, the code is the value of `error.details.error_code`. The endpoint-specific code is `sandbox_egress_restricted`, and it arrives with HTTP status 403. The general HTTP errors that every Claude API method can return are also possible here, so a failed call is not always this one.

*Wrong kind of credential.* A request that registers GitHub Actions looks like this:

```bash
curl https://api.anthropic.com/v1/organizations/federation_issuers \
    -H 'Content-Type: application/json' \
    -H 'anthropic-version: 2026-10-21' \
    -H "Authorization: Bearer $ANTHROPIC_API_KEY" \
    -d '{"issuer_url": "https://token.actions.githubusercontent.com", "name": "github-actions"}'
```

The name `ANTHROPIC_API_KEY` invites a mistake: putting an Admin API key in the variable. This endpoint does not accept Admin API keys. The bearer value must be an OAuth access token carrying the `org:admin` scope. Run `ant auth login --scope org:admin` to obtain one, or get it through a workload identity federation rule.

*Status 409.* The `name` slug is unique within an organization. If an issuer named `github-actions` already exists, sending that name again returns 409.

*Status 403.* Compare `error.details.error_code` with `sandbox_egress_restricted` before drawing a conclusion from the status number alone.